# Questions and answers: finding a memory store inside a Managed Agents session

These answers cover memory stores in Claude Managed Agents, a beta feature for keeping text documents across sessions. The directory details do not apply on Amazon Bedrock, where service-run memory tools give the agent access instead of a mounted directory.

**What will my store's directory be called?**
The display name is converted to a slug and placed under `/mnt/memory/`. Conversion lowercases the name and swaps every stretch of non-alphanumeric characters for a single hyphen. A store called "Demo Memory" ends up at `/mnt/memory/demo-memory/`.

**Should my code compute that path from the name?**
No. Read `mount_path` from the memory-store resource on the session, since it contains the exact path. The Java and PHP SDKs spell the field `mountPath`, and C# and Go use `MountPath`.

**How does the agent find out where to look?**
Managed Agents inserts a brief note about every mount into the system prompt automatically. The note has up to five parts: display name, mount path, access mode, the store's `description`, and the `instructions` you provided on the session resource, if any.

**Is attaching different on a self-hosted environment?**
The steps are identical for cloud and self-hosted environments: include a `memory_store` entry in `resources` when creating the session. That is also the only resource type a self-hosted environment takes. Self-hosted sessions on Claude Platform on AWS and on Claude Models on Google Cloud (Anthropic managed) do not support memory stores.

**Does the agent need anything enabled?**
Yes. The agent toolset is required for working with the directory, so enable it when you create the agent.